**Q: I listed our federation rules through the Claude API and expected `match` to be a single string. What's actually inside it?**

`match` is an object. In the example response from `GET /v1/organizations/federation_rules`, a federation rule's `match` holds four fields: `audience`, `claims`, `condition` and `subject_prefix`.

```json
"match": {
  "audience": "audience",
  "claims": {
    "foo": "string"
  },
  "condition": "condition",
  "subject_prefix": "subject_prefix"
}
```

Those values are placeholders. Note that `claims` is nested one level deeper as a map whose values are strings, whereas the other three fields are shown as plain strings. Parse `match` as a structure rather than as text.